Amara, a data engineer at a Claude Enterprise energy company, is designing a warehouse table for add-on assignment rules. She wants one column for when a group first received a rule and another for when it was last edited.

Each object in `data` from the Plugins API's List Plugin Installation Settings endpoint supplies both:

```json
{
  "created_at": "2026-03-14T09:26:53.589793Z",
  "installation_preference": "auto_install",
  "plugin_id": "plugin_01JyHfbRkZvD1gW7oTqXc3Ne",
  "target": {
    "type": "organization"
  },
  "type": "plugin_installation_setting",
  "updated_at": "2026-03-14T09:26:53.589793Z"
}
```

`created_at` records when the target was first given a setting for this Plugin, and `updated_at` records when that setting last changed. `plugin_id` identifies the Plugin, `target` says whose setting it is, and `installation_preference` is the setting the target holds. The top-level `type` is always `plugin_installation_setting`, so Amara does not need a column for it.